# Continuing in the Claude tab after compaction fails

A user in the Claude tab of Claude Desktop on third-party (3P) who sees `Your context window is full` has two options, depending on whether summary requests through the LLM gateway work yet. If they keep failing, the user can withdraw the latest message, get its text back in the message box, and send something smaller by selecting **Go back**. If the problem is resolved, the conversation can be compacted and the interrupted turn completed by selecting **Try again**.